**Q: The Secret cleanup command for a Helm MCP tunnel lists three names, but my cluster only has one. Did something go missing?**

No. Which Secrets exist depends on how you set up the MCP tunnel (research preview on Claude Platform). With programmatic access, the setup component created one Secret named after the Helm release. Without programmatic access, you made two yourself: `mcp-tunnel-token` and `mcp-tunnel-cert`.

The teardown command names all three so that it covers either setup, and it includes `--ignore-not-found` for the names that don't apply to you:

```bash
kubectl -n mcp-tunnel delete secret \
  mcp-tunnel mcp-tunnel-token mcp-tunnel-cert \
  --ignore-not-found
```

Run it as the last teardown step, once the stack is stopped and the tunnel is archived.